Every agent receives a scope that has no role attached, in a Keycloak realm serving a self-hosted Claude Managed Agents deployment. To restrict an MCP server scope to the intended agents, open its client scope and assign a role on the **Scope** tab. That role is a realm role made for this one scope: it contains no other roles, belongs to no group, and is not among the default roles.